**Any real example of a Claude agent doing negotiations at volume? I'd like a number.**

Curative is one. The company is building a national provider network with agents on Claude, and one of them is a deal-making agent that negotiates contracts with providers. Anthropic's story on Curative puts the volume at more than 2,000 provider contracts a week, written there as "2,000+." The figure counts the contracts that the agent negotiates each week. The story is titled "How Curative is building a national provider network with agents on Claude."